A math homework helper changes how hard Claude works between problems. Doing so right after Claude's reply succeeds. One day the app also adds a written note for Claude at the same spot, and the request returns a 400 error.

The Claude Messages API treats the two messages differently. A `role: "system"` message with empty `content` that sets only `output_config.effort` (per-message effort, in beta) can follow any turn, as long as it goes after everything already sent. A system message carrying content must follow a `user` turn or an `assistant` turn ending in a server tool result, then end `messages` or precede an `assistant` turn. Consecutive system messages are judged together, so the effort-only message next to the note falls under the content rule. Placing the pair right after the student's next `user` turn satisfies it.